**Q: For a complicated question about Slack history, the goal is one carefully built query that captures everything, isn't it?**

The slack-search skill advises the opposite. This skill, which ships in the partner-built Slack plugin in the GitHub repository anthropics/knowledge-work-plugins, tells Claude: "Don't rely on a single search." A complex question should be broken into smaller searches, run in this order:

1. Search for the topic.
2. Search for specific people's contributions.
3. Search in specific channels.

Slack's modifiers fit the later steps, since `from:username` limits results to one person's messages and `in:channel-name` limits them to one channel.